**Q: Our service pins an older `anthropic-java`. Before I add the `auto` permission policy to a Claude Managed Agents agent, is there a minimum version I should check?**

Yes: the `auto` permission policy needs Java SDK 2.63.0 or later. If your pin is below 2.63.0, upgrade first. A dependency on 3.24.0, for example, satisfies the requirement:

```xml
<dependency>
    <groupId>com.anthropic</groupId>
    <artifactId>anthropic-java</artifactId>
    <version>3.24.0</version>
</dependency>
```

On a supported version, set the policy as the agent toolset's default by adding this to the `BetaManagedAgentsAgentToolset20260401Params` builder:

```java
.defaultConfig(BetaManagedAgentsAgentToolsetDefaultConfigParams.builder()
    .permissionPolicy(BetaManagedAgentsAutoPolicy.builder().build())
    .build())
```

Under `auto`, a tool call can pause for approval, so plan for the loop that streams session events to answer it.